The `examples/` directory of the Claude Code Migration Kit holds a complete example run. It includes a filled-in rulebook, an inventory, a diff report and parity scripts. Separately, the file `RUN-NOTES.md` records what the kit's README calls "receipts from this kit's own test runs." The kit is published in the GitHub repository anthropics/code-migration-kit-with-claude-code.